**Saving custom skills before an account move**

Nadia, a bookkeeper, built several custom skills in her personal Claude account for her month-end reports. Her firm now has a Claude Team plan, and she assumes the skills will travel with her chats when she moves her account.

They won't. Custom skills have no migration path when a personal Claude account moves to a Team or Enterprise organization. Once the move finishes, the personal account closes, and skills left in it are deleted with the account per Anthropic's data retention practices.

To keep a skill, she downloads it from her personal account before migrating:

1. Go to Customize > Skills.
2. Click the skill to open it.
3. Click "..." and select "Download."

She repeats these steps for each skill she wants, and only then clicks "Move now."